**Q: Plan mode in Claude Code is strictly read-only, right? It never runs a command without asking me?**

Not quite. On your computer, the `plan` permission mode runs reads without asking, and it also runs commands that the auto mode classifier reviews and approves. That classifier is a model that reviews actions instead of you, so a command it approves can run in plan mode with no permission prompt.

Plan mode is best for exploring a codebase before changing it. To start a session in it from the CLI:

```bash
claude --permission-mode plan
```

When you finish exploring, you can move the running session to a different permission mode, for example with Shift+Tab in the CLI.